Getting a customer's ticket in front of Claude for classification can happen through either of two mechanisms. The ticketing system can send a webhook event to the service that runs your routing code, and that mechanism is called push-based. Alternatively, your code can follow a schedule and retrieve the newest tickets itself, which is called pull-based. The APIs that your support ticketing system provides decide which mechanism suits your Claude ticket router.